**Authenticating Claude Code to an OpenTelemetry collector**

A collector that requires a bearer token needs Claude Code to attach a header such as `Authorization=Bearer token` to its OTLP exports. The general place for that header is `OTEL_EXPORTER_OTLP_HEADERS`. Headers meant for only one signal go in `OTEL_EXPORTER_OTLP_METRICS_HEADERS` or `OTEL_EXPORTER_OTLP_LOGS_HEADERS`. Headers behave differently from per-signal endpoints and protocols, which override their general setting: Claude Code combines per-signal headers with the general ones.

```bash
export OTEL_EXPORTER_OTLP_LOGS_HEADERS="Authorization=Bearer token"
```